**Q: I already set `effort` in my subagent's definition, but for one tricky run I'd like a different level without editing the file. If I just ask Claude, does that work, and does it stick when the subagent is resumed?**

It works on Claude Code v2.1.292 or later, provided the subagent isn't a fork. When you ask Claude to run a non-fork subagent at a specific effort level, Claude can pass an `effort` parameter for that invocation. The parameter overrides the `effort` field in the definition, and it stays in effect when that subagent is resumed.

One setting outranks it. The `CLAUDE_CODE_EFFORT_LEVEL` environment variable takes precedence over both the per-invocation parameter and the definition's field, so while that variable is set, neither of them decides the level.